Doppel, a social engineering defense platform powered by Claude, can be bought through Claude Marketplace. Customers who are eligible can put a portion of their Anthropic commitment toward the purchase. That option is conditional on eligibility. Doppel's listing directs organizations to contact the team to find the right purchasing path.